**Q: Some of my deals look dead in HubSpot only because nobody logged the emails. Would crm-autopilot notice that?**

Its cleanup example, in Anthropic's Small Business plugin, covers that case. The made-up deal "Acme Q2 Expansion" looks stale because its `notes_last_updated` date is 22 days old. The skill checks that against recent emails and meetings and finds newer activity: an Apr 18 email from Sarah titled "Re: Acme pricing" and an Apr 20 meeting titled "Acme — legal review walkthrough." Neither was ever logged to HubSpot, so the skill proposes logging both as activities on the deal. The logging is a proposal in the review list and happens only after the user approves it.